**Prompt caching savings across three models on one job**

Prompt caching on the Claude API removed more than four fifths of the cost of Anthropic's 20-issue triage job on each model. Claude Sonnet 5, run with caching off and on, went from $3.36 USD to $0.57 USD a session (83%). Claude Opus 5.5 at `medium` effort went from $6.93 USD to $1.02 USD (85%), and Claude Sonnet 5.5 from $3.70 USD to $0.51 USD (86%). Those last two baselines were not separate runs: Anthropic re-priced recorded tokens from 5-minute-cache, no-pause sessions, billing every input token at the input price.